**I've got an old email address for a contact and I'm not sure it still works. I assumed RocketReach's checker just looks at whether the address is formatted properly. Is that all it does?**

Format is only the first of three checks. The verify-email component of the RocketReach plugin for Claude Code and Cowork tests whether an email address that you already have is deliverable. It confirms the format, checks that the domain accepts mail, and probes the mailbox on the receiving mail server. The results it returns include valid, invalid and catchall. To find a person's email in the first place, the plugin's enrich-person component returns verified emails and phones.